A tools engineer at a game studio wants a report of the spending caps that are in effect. She reuses a Go helper that accepts a page of `anthropic.BetaSpendLimit` values, and the compiler reports a type mismatch on the new call.

The call she needs in the Anthropic Go SDK is the beta method `client.Beta.Organization.SpendLimits.Effective.List`, which lists effective spend limits through GET /v1/organizations/spend_limits/effective. Its items have a different type from those of `SpendLimits.List`: the method returns a `*pagination.PageCursor[anthropic.BetaSpendSummary]`, not a page of `BetaSpendLimit`.

```go
// client: the SDK client; ctx: a context.Context
// query: anthropic.BetaOrganizationSpendLimitEffectiveListParams
page, err := client.Beta.Organization.SpendLimits.Effective.List(ctx, query)
if err != nil {
	return err
}
// page is *pagination.PageCursor[anthropic.BetaSpendSummary]
```

Her helper needs a version that accepts `BetaSpendSummary` items, and the query argument is an `anthropic.BetaOrganizationSpendLimitEffectiveListParams`.